**TLS proxy address as the `-base-url` value**

The TLS proxy that you put in front of a self-hosted Claude Managed Agents server supplies the `-base-url` for `cma-server-admin bootstrap` when workers run on another machine: pass the proxy's `https` address. The admin CLI itself calls the server at that address, so run it somewhere that can reach it. Workers sharing a machine with the quickstart stack use the local address instead:

```bash
echo "$ANTHROPIC_API_KEY" | ./cma-server-admin bootstrap \
  -base-url http://127.0.0.1:8400 -name my-env -key-file -
```